**Worked example: a Windows developer running Claude Code on Bedrock**

Consider a developer who uses Claude Code on Windows, reaches models through Bedrock, and has pinned a default Opus model. She updates through releases 2.1.84, 2.1.85 and 2.1.86.

First she opts in to the PowerShell tool, which 2.1.84 added for Windows as a preview. That release also became better at detecting dangerous removals of drive roots like `C:\` or `C:\Windows`, and 2.1.85 improved detection of dangerous PowerShell commands.

Next she finds that Claude Code's detection of effort and thinking support does not fit her pinned model. Release 2.1.84 offers an override for third-party providers (Bedrock, Vertex and Foundry): the `ANTHROPIC_DEFAULT_{OPUS,SONNET,HAIKU}_MODEL_SUPPORTS` variables. She uses the Opus one, `ANTHROPIC_DEFAULT_OPUS_MODEL_SUPPORTS`. To change how the model is labeled in the `/model` picker, she turns to the `_MODEL_NAME` and `_DESCRIPTION` variants.

She then wants the streaming idle watchdog, which acts on idle response streams, to wait two minutes rather than its default of 90 seconds. The variable for this also came with 2.1.84:

```
CLAUDE_STREAM_IDLE_TIMEOUT_MS=120000
```

Prompt caching, the reuse of previously processed prompt content, improved along the way. In 2.1.84, global system-prompt caching began working with `ToolSearch` enabled, even for users with MCP tools configured. With 2.1.86, dynamic content was removed from tool descriptions, which improved the cache hit rate for users on Bedrock, Vertex and Foundry.